# Glossary of names in the Linked billing refresh sample (Python)

These names come from Anthropic's Python sample that refreshes a Linked billing customer's OAuth tokens. Claude Platform OAuth is in beta, and its endpoints and parameters can change.

**`TOKEN_URL`** is `"https://auth.claude.com/v1/oauth/token"`, the address that receives the refresh.

**`CLIENT_ID`** holds your app's ID, which starts with `clid_`.

**`JWT_BEARER`** is `"urn:ietf:params:oauth:client-assertion-type:jwt-bearer"`, sent as `client_assertion_type`.

**`REFRESH_MARGIN_SECONDS`** is 600. An access token with more time left than this is returned as is, unless the refresh is forced.

**`REQUEST_TIMEOUT`** is `httpx2.Timeout(10, connect=2)`.

**`SECOND_REQUEST_DEADLINE_SECONDS`** is 4. Keep it lower than the 10-second read timeout, so a request that timed out is never repeated.

**`ConnectionTokens`** is the dataclass for one connection's stored record. Both token fields use `field(repr=False)`, so printing the object shows neither token.

**`load_tokens()` and `save_tokens()`** are placeholders. Each raises `NotImplementedError` until you write it for your own secret store.

**`connection_locks`** maps a connection ID to a `threading.Lock`. It covers one process, so a service with several replicas needs a lock that all of them share.

**`on_hold`** is True when the refresh token might have been used and must not be sent again.

**`hold_reason`** explains a hold. It reads `"lost"` from just before each send, and is rewritten to `"invalid_grant"` if the first response's body contains `"error": "invalid_grant"`. Later calls to `refresh_connection()` put this value and the connection ID in the `RefreshOnHoldError` message.

**`error_body()`** returns the response's JSON object, or `{}` when `response.json()` raises `ValueError` or yields something other than an object. The tests for `"type": "error"` and `"error": "invalid_grant"` rely on it, so a non-JSON response cannot break them.